`middleware:` on `Anthropic::Client.new` is where client-side refusal fallback is installed in the Anthropic Ruby SDK. It is meant for providers that lack server-side fallback support. The client gets an `Anthropic::BetaRefusalFallbackMiddleware` built with that provider's model ID, the `fallbacks` parameter is left out, and every `client.beta.messages` call passes the conversation's single `Anthropic::BetaFallbackState` through `request_options`.

```ruby
client = Anthropic::Client.new(
  middleware: [Anthropic::BetaRefusalFallbackMiddleware.new([{model: provider_fallback_model_id}])]
)
state = Anthropic::BetaFallbackState.new  # one per conversation

client.beta.messages.create(
  model: provider_model_id,
  max_tokens: 16000,
  messages: [{ role: "user", content: "Summarize the key points" }],
  request_options: {fallback_state: state}
)
```